# How to reconnect to a Claude Managed Agents session in TypeScript

These steps follow Anthropic's reference custom tool loop for Managed Agents (beta namespace, `@anthropic-ai/sdk` 1.19.0 or later), which answers tool calls and survives dropped streams.

**1. Build the sessions client.** Raise the SDK's retry count once and reuse the object for `events.send`, `events.stream`, `events.list` and `retrieve`, each of which takes the session ID.

```typescript
const sessions = client.withOptions({ maxRetries: 10 }).beta.sessions;
```

**2. Open the stream, then read history.** With the stream already open, no event can slip into the gap between the two requests. Stop here if the session's status is `terminated`.

**3. Discard local state and replay.** Empty the seen event IDs, the recorded calls and their states on every attempt, then pass the entire history through your event handler (`track` below). The result owes nothing to what a previous stream happened to deliver.

```typescript
stream = await sessions.events.stream(session.id);
if ((await sessions.retrieve(session.id)).status === "terminated") break;
seen.clear();
calls.clear();
states.clear();
done = false;
for await (const event of sessions.events.list(session.id)) track(event);
```

This fragment sits inside a `while (true)` loop, and `done` is the flag for a finished turn.

**4. Wrap stream reading in its own `try`.** Any failure of an open stream should lead to a reconnect, whatever the error's class, because some runtimes throw an error of their own when a stream times out.

**5. Be stricter about connecting.** Retry an `Anthropic.APIError` only when its status is 5xx, 408, 409, 429 or absent. Rethrow everything else.

**6. Clean up and pause.** Call `stream?.controller.abort()` in a `finally` block, and wait 1 second before the next attempt.